`create_skills_message` is the Python helper that the Claude Cookbook notebook "Claude Skills for financial applications" (October 15, 2025) uses to generate each document. It belongs to the notebook and takes the Anthropic client, a prompt, a list of Skills and a `prefix` argument. It returns two values: the API response and a list of file download results.

```python
excel_response, excel_results = create_skills_message(
    client,
    excel_pipeline_prompt,
    [{"type": "anthropic", "skill_id": "xlsx", "version": "latest"}],
    prefix="pipeline_1_metrics_",
    show_token_usage=False,
)
```